A Claude artifact differs from the other things Claude can make beside the chat in one respect: it has a page that can be shared and edited with teammates right in Claude. Claude can also produce a file for the user to download, or export work to other places such as PowerPoint or Google Docs. Such a file is not an artifact, even though Claude built it during the same kind of conversation.